Priya maintains a support bot for a furniture retailer, and her agent keeps notes about return policies as text documents in a memory store. One note seems to be wrong, and she wants to read that single document without pulling every note the store holds. Her workload runs through Amazon Bedrock.

The Claude API's Retrieve a Memory endpoint does this job. A memory is a text document at a path inside a memory store, and the endpoint returns exactly one of them. On Amazon Bedrock the route is:

```
GET /anthropic/v1/memory_stores/{memory_store_id}/memories/{memory_id}
```

Priya fills in the ID of the store and the ID of the note, then sends a GET request to `https://bedrock.$AWS_REGION.amazonaws.com` with that path. The documented example includes the beta header `anthropic-beta: managed-agents-2026-04-01`. She gets back one `BetaManagedAgentsMemory` object for the note she asked for.